**What do "pure design" and "artistic freedom" mean in the canvas-design skill?**

Both are essential principles in the canvas-design skill from Anthropic's anthropics/skills repository. "Pure design" states the goal in these words: "This is about making ART OBJECTS, not documents with decoration". A text-led page with ornaments added would miss that target.

"Artistic freedom" concerns the handoff between the skill's two steps. Claude first writes a design philosophy, an aesthetic worldview, and what the skill calls "the next Claude" then interprets it visually. The philosophy therefore has to provide creative room so that the interpreting step can make its own choices.